A choir director's Python helper should drop the agent's finished rehearsal plan onto his laptop. It sometimes dies with an index error when it reaches for the first file.

In Claude Managed Agents (beta), files that the agent writes to `/mnt/session/outputs/` are fetched through the Files API. The script lists the session's files, confirms that the list holds something, downloads by ID and writes the content to disk:

```python
files = client.beta.files.list(scope_id=session.id, betas=["managed-agents-2026-04-01"])

if files.data:
    content = client.files.download(files.data[0].id)
    content.write_to_file("/tmp/output.txt")
```

The `if files.data:` line prevents the crash on an empty list. The beta header on the list call is required for filtering by `scope_id`. An empty result need not mean that nothing was produced, since files can show up a few seconds after the session goes idle. Listing again after a short delay covers that case.